# Worked Example: Checking Draft Notes Against Task 1

Suppose an analyst reviews research notes on a hypothetical software company against Task 1 (Company Research) of the initiating-coverage skill, from Anthropic's anthropics/financial-services repository. Four gaps emerge.

**The revenue notes say only that the company sells subscriptions to enterprises.** Step 2, Business Model Analysis, asks for more. Revenue mapping covers what is sold, the pricing approach (subscription, transaction, license and so on), who pays and typical deal sizes. Customer segmentation covers enterprise versus SMB (small and medium-sized business) versus consumer, and also industries served, geographic distribution and concentration in the top 10 customers.

**The sales notes mention a direct sales team and a gross margin.** Step 2 weighs direct sales against channel partners and also documents sales cycle length, customer acquisition strategy and distribution model. Its unit economics add net revenue retention and payback periods to gross margins. LTV/CAC, the ratio of customer lifetime value to acquisition cost, is included if available.

**The CFO bio runs 150 words and lists one earlier job.** Step 3, Management Research, sets the length at 300-400 words and expects the last 2-3 positions and companies. The bio also needs the current role and responsibilities, key accomplishments and track record, education and credentials, years in the industry and time at the company.

**The competition notes are a bare list of names.** Step 4, Competitive Intelligence, builds a framework that maps rivals on dimensions such as price, features and scale. It names the company's advantages and vulnerabilities and assesses switching costs and network effects. The documented insights state the market leaders, the company's rank, its unique differentiators and its competitive threats.